Someone who wants to check what they still owe another person after a meeting, what they agreed to, or simply what was said can ask Claude, provided Vylo is connected. These questions concern the user's own conversations. Vylo is the meeting recorder and note writer in the Claude marketplace, and its listing gives asking such questions as the reason to connect it to Claude.